**Q: I assume Custom Universe is a paid hosted service. What does it do, anyway?**

It is free to use. Custom Universe relies on open-source models and algorithms, and its team says users can run it on their own GPUs. The project, which took third place at the Claude Opus 4.8 Build Day hackathon, is a real-time engine that converts a single phone photo into an editable, photorealistic 3D scene. Photograph a chair, for example, and Custom Universe makes it a 3D object. You can drop that object into a scene, restyle it with a text prompt, and move it around while the rendered image updates in real time. Jake Stevens and Mauricio Pereira built it.